A translation agency's agent saves a glossary file to disk during one job. In the next job, the file is missing, and the agent picks different terms. The developer assumed that all jobs wrote to a common disk.

In a Claude Managed Agents (beta) cloud environment, sessions do not share filesystem state. Each session has its own isolated Linux container, so a file written in one session is not visible in another.

A memory store behaves differently: sessions that attach the same memory store share it. To carry the glossary across jobs, the agency can keep it in one memory store and attach that store to each session that needs it.

The sharing also matters for isolation. Filesystem separation does not cover a store that several sessions attach. If two clients' glossaries should stay apart, their sessions should not attach the same memory store.